**Q: What can Claude Desktop do with the Filesystem Server? And will it touch my files without asking?**

The Filesystem Server is a local MCP (Model Context Protocol) server that gives Claude Desktop four kinds of tools:

- reading file contents and directory structures
- creating new files and directories
- moving and renaming files
- searching for files by name or by content

It won't act without asking. Every action needs your explicit approval before it is executed, which keeps you in control of what Claude can access and modify. If you ask Claude to gather the images on your desktop into a new folder, it requests approval before carrying out any file system operation, and you can deny the request.